**"Open my list and add milk" opens the MCP App but adds nothing**

*My view registers `add_item` and renders without errors. In a fresh conversation I told Claude to open the shopping list and add milk, all in one message. The app appeared, but Claude didn't use the tool. What did I break?*

Possibly nothing. When the first MCP App view opens in a conversation, Claude receives that view's app tools (the tools registered in the view's script) with your next message. During the message that opened the app, Claude had no `add_item` tool to call. Split the request in two:

1. Ask Claude to open the app, and name your connector in the message.
2. In a second message, ask it to add milk.